Kenji, a solutions consultant, has a requirements document for a client's cloud project. While searching for products through Claude, he asks himself whether the catalog connection has any way to handle files, to show him which ones were uploaded, and to remove an outdated draft.

The AWS Marketplace plugin for Claude has three file tools on its list in the Claude marketplace:

```
generate_aws_marketplace_file_upload_url
get_aws_marketplace_uploaded_files
delete_aws_marketplace_uploaded_file
```

Going by their names, the first generates a URL for uploading a file, the second gets the uploaded files, and the third deletes an uploaded file. Together they match Kenji's three questions: adding a file, checking what is there, and removing one. The spelling differs slightly between the last two, since the `get` tool ends in the plural `files` and the `delete` tool ends in the singular `file`.